**Agents, Sessions and Environments in the Claude API**

*I keep seeing agents, sessions and environments mentioned for Claude Managed Agents. How do they differ, and are they in beta?*

All three APIs are in beta, and each covers a different piece.

The Agents API (`POST /v1/agents`, `GET /v1/agents`) defines reusable, versioned agent configurations for Claude Managed Agents.

The Sessions API (`POST /v1/sessions`, `GET /v1/sessions/{id}/events/stream`) runs stateful agent sessions in managed cloud sandboxes.

The Environments API (`POST /v1/environments`, `GET /v1/environments`) configures the sandbox templates for those agent sessions.

To describe an agent you plan to reuse, call the Agents API. Setting up the sandbox template falls to the Environments API, and actually running the agent is the job of the Sessions API.